After removing a security sign-off, a developer at a sailing-club membership app reviews what happened. The pop-up never spoke of a note, and the history entry doesn't either, so he concludes that none was lost.

Neither signal supports that. The Security posture page in claude.ai does ask for confirmation before clearing an attestation. When the organization cannot see the comment, however, that confirmation omits it, although clearing deletes it permanently. One case differs: an Accepted risk or Failed attestation on an automatic control, noted as not in effect because the check passes, does warn that any saved comment will be deleted.

The Activity Feed records that the clear took place, with no sign that a comment went with it. A member who gets the hidden-comment message should contact the Anthropic account team before clearing.